**Q: So I realized my Zoom app was missing a scope, went and added it, and I'm honestly a bit lost about what to do next. Is there a checklist for the permissions side?**

There is a short one in the REST API preflight runbook of the partner-built Zoom plugin, found in Anthropic's knowledge-work-plugins repository. Under "Confirm Scope and Account Context" it advises three things. First, verify that the token actually contains the required scopes, meaning the permissions your calls need. Second, for admin or account-level operations, verify the app and account permissions. Third, re-authorize after scope changes. That last item applies to you directly: you changed scopes, so re-authorize, then confirm that the token carries the new scope.